**I'm new to this. Listing federation issuers apparently needs an "org:admin OAuth token". Where do I actually get one?**

There are two sources for the token that the Claude API's List Federation Issuers endpoint (`GET /v1/organizations/federation_issuers`) needs. The first is to log in from the command line and ask for the scope explicitly:

```bash
ant auth login --scope org:admin
```

The second is a workload identity federation rule. Either route works as long as the resulting OAuth access token has the `org:admin` scope. An Admin API key is not a substitute, because this endpoint does not accept Admin API keys. Once you have the token, pass it as the bearer token in the `Authorization` header.